**`BetaModelCapabilities` and `BetaCapabilitySupport`**

`BetaModelCapabilities` is the object in the Claude platform's beta Models API that holds a model's capability information. `BetaCapabilitySupport` is a smaller object from the same API that indicates whether a capability is supported. It has a single field, `supported`, a boolean stating whether the model supports the capability in question. An instance for a supported capability looks like this:

```json
{"supported": true}
```